`networking.allowed_hosts` on a vault credential in Claude Managed Agents (beta) is not a network permission. Its job is to choose which outbound requests receive the stored secret. Whether the agent can reach a domain at all is decided separately, at the environment level. A secret-substituted request succeeds only when the credential and the environment both include the domain, each one either through `unrestricted` networking or by naming the domain explicitly in `allowed_hosts`.